**I thought that a Claude Tag credential kept its secret once stored, so I left it out of my update. Why is the API asking for it again?**

Some updates require it. The Claude Tag API, a beta available to Claude Enterprise organizations, needs the secret in `auth` for two kinds of change to a Bundle's credential: an update that lets the credential match more requests, and an update that alters another field of `auth`. Leaving it out of either gives status `400` and the code `credential_auth_required`:

```text
auth: must include the secret in an update that lets the credential match more requests or changes another field of auth
```

Resend the same update with the secret included. In the C# and Go SDKs, the field is named `Auth`.